# Case history: one plugin's `reach` across five releases

A Claude Enterprise team maintains a release-notes plugin. Each stored version gets a `reach` from the Plugins API: one value (`remote`, `privileged` or `contained`, or `null` when unclassified) that summarizes how far the version extends on members' machines and beyond. The plugin never declares an MCP server or a CLI, so no release below is `remote`.

**Release 1: `contained`.** Two skills, a command and an agent ship, and no file meets a privileged condition.

**Release 2: `contained`.** A skill gains frontmatter that pre-approves tools:

```yaml
allowed-tools: AskUserQuestion, TodoWrite
```

A value drawn only from `AskUserQuestion`, `TodoWrite` and `ToolSearch` does not count, and neither does an empty one. One tool outside that set, in any Markdown file, would have counted.

**Release 3: `privileged`.** The command's body now includes shell-command syntax below its frontmatter. Claude Code can execute such a command before the text goes to Claude. Text that an argument or plugin option could turn into such a command would have been rated the same way.

**Release 4: `privileged`.** The shell syntax is gone, but a hook that posts to a URL takes its place. Hooks of every type qualify. Privileged items act where the member's session runs, which may be the member's own computer, and this hook shows that data can still travel elsewhere from there.

**Release 5: `privileged`.** The hook is dropped, and the plugin declares settings that it applies to the member's app.

Returning to `contained` requires a version that meets none of these conditions. It also requires that the server can rule them all out, because a non-`remote` version with an unresolved condition is rated `privileged`.